**"saved conversation has changed" about a subagent**

*So I had Claude hand part of a refactor to a subagent, went off for lunch, came back, and now Claude Code is telling me `saved conversation has changed` about that subagent. How do I get the work finished?*

You have two ways forward. Ask Claude to finish the task itself, or ask it to start a new subagent. If you pick the second route, say explicitly that the new subagent must not be a fork, since that condition is part of the fix. For example:

```text
Finish the refactor yourself.
```

or

```text
Start a new subagent for the refactor, and don't make it a fork.
```

Either request is a valid recovery for this message in Claude Code.